Data from November 1, 2026 (UTC) in Claude Enterprise cost and usage reports may arrive without a model, product, or context window value. Make your parser accept `null` for `model`, for `product`, and for `context_window`. This was announced on December 22, 2026, and it applies to reports from two APIs: the Claude Enterprise Analytics API and the Usage and Cost Analytics API.